Handling patents and inventions from inside a Claude conversation is the purpose of a marketplace plugin called Lightbringer. Its listing covers three kinds of work: searching an IP (intellectual property) portfolio; drafting, validating and submitting inventions; and collaborating on patent reviews. All of it happens in the chat once the user has connected their Lightbringer organisation to Claude.